**Retry keeps failing on a large skill**

Chloe, a procurement specialist, saved a skill of nearly 1 MB in Claude Desktop on third-party (3P). It shows **Not reviewed**, so she can't use that version, and clicking **Retry** five times changed nothing.

Skill scanning sends a skill's text to a Claude model on the organization's provider. A 1 MB skill or plugin can be longer than 200K tokens, so its scan relies on the model's 1M-token context window. If the provider or the gateway rejects requests of that length, the scan fails with **Not reviewed**, and **Retry** fails the same way. Chloe's administrator should check whether such long requests are being rejected.

Older installs carry an extra risk. Before Claude Desktop 20.10192.0, a user in this position can't go back to the earlier version of a skill that they edited.